**How can I check from code whether our org has the Compliance API turned on?**

Call the Get Compliance Settings endpoint of the Claude API: `GET /v1/organizations/compliance_settings`. It retrieves your organization's Compliance Settings, and the `state` field in the result reflects whether the Compliance API is enabled for that organization.

```bash
curl https://api.anthropic.com/v1/organizations/compliance_settings \
    -H 'anthropic-version: 2026-10-21' \
    -H "Authorization: Bearer $ANTHROPIC_API_KEY"
```

Read `state.type` in the response, which is either `"enabled"` or `"disabled"`. If your organization has a parent organization, the state you see is inherited from the parent's configuration, or is `enabled` when the Compliance API is on for your organization by itself.